A bookkeeper spends her day in a spreadsheet on her Mac. Whenever she has a question for Claude, she hunts for the Claude window, types there, and then has to find her place in the spreadsheet again. Quick entry, a feature of Claude Desktop on Mac, removes that detour. It opens Claude instantly from any app, so she can ask without navigating away from the task in front of her.

Once the shortcut is enabled, she double-taps the Option key and can start a chat, capture a screenshot, or share an application window. With the optional voice shortcut turned on, she can also dictate by pressing Caps Lock. Quick entry needs macOS 12 or later (macOS 14 or later for dictation), and Claude Desktop must be running, though it can stay in the background. Windows users of Claude Desktop don't currently have quick entry.